Scoping a pharmacy-supply wholesaler's ordering assistant, a developer wants to know how much glue code each capability will cost her. The assistant must check warehouse stock, edit a text price list, and look up manufacturer news online.

Claude Platform sorts tools into three groups by who writes the schema (the description of a tool's inputs) and who runs the code.

- **Your own tools:** she writes the schema, and her application runs each call. The stock check belongs here.
- **Anthropic-schema client tools:** Anthropic publishes the schema, and her application still runs each call and returns a `tool_result`. The text editor tool covers the price list.
- **Server tools:** these run on Anthropic's infrastructure with no handler code in her application. Web search covers the news.

The stock check costs a schema plus a handler, the price list costs a handler, and the news lookup costs neither.